An instrument builder in an imaging lab has spent two years on a technique and is being pushed to promise it to one disease area. She would rather see where it works best. Her instinct matches one of four common choices in the Parameter Fixation Strategy reference of Anthropic's bio-research plugin: fix the tool, meaning the experimental approach, and let the system and the question float.

This is a good fit, according to the reference, for a scientist who is developing or mastering a technology. Leaving the organism or cell type and the biological question open enables finding the best applications and comparing across systems. The example given is: "I'm building a new microscopy method; I'll find the most impactful uses".

She therefore keeps the technique as her fixed parameter and compares candidate samples and questions to find its strongest uses.